To add a runnable sample program to Anthropic's Go library, a contributor creates a `main.go` file inside a directory of their own naming, declares `package main` and writes a `main` function. The file belongs at `examples/<your-example>/main.go`, and this command starts it:

```sh
$ go run ./examples/<your-example>
```

This layout comes from CONTRIBUTING.md in the anthropics/anthropic-sdk-go repository, which holds the Anthropic SDK for Go.